Coaches using a match analysis app often type follow-up questions while footage is still being processed. Claude has already ended its turn, and the processing call is async: on the Claude API it was answered with a running result, and its output will go out as a late result.

What the application sends depends on whether that output exists yet. With nothing ready, the coach's message goes out as usual and the call stays running. With a result ready, both share one message, result first:

```json
{
  "role": "user",
  "content": [
    { "type": "tool_result", "tool_use_id": "toolu_01", "content": "Footage processed: 14 shots tagged." },
    { "type": "text", "text": "Who pressed highest in the second half?" }
  ]
}
```

`tool_result` blocks always precede text, in any order among themselves. Claude Haiku 5.5 is the exception: the result gets its own request, and the coach's text follows Claude's response.